**Code review: a `.catch` handler that refuses too much**

A teammate submitted this JavaScript for an organization's Claude Code policy mod, a plugin whose `plugin.register` hook decides whether another mod loads. `checkMod` is the named function that holds the check.

```javascript
on('plugin.register', checkMod).catch(async ($, e, next) => {
  return { refuse: 'Acme policy check failed, so this mod was not loaded' }
})
```

**Comment 1: there is no tier test.** The handler refuses whichever mod was being checked. `e.tier` is one of `prepend`, `user`, `append` or `builtin`, and every mod a person installs is `user`. Start with `if (e.tier !== 'user') return next(e)`, so that an error in our check doesn't stop built-in mods or the mods we list ourselves.

**Comment 2: the refusal is too broad.** On Claude Code v2.1.326 or later, `{ refuse }` keeps the entire plugin out, including its MCP servers and the hooks in its `hooks/hooks.json`. We want to stop only the unchecked mod. Those versions supply `e.provides`, the plugin's parts by kind. When it is present and `next.called` is false, call `next` with `modules` emptied.

**Comment 3: keep the refusal as the last branch.** `checkMod` might throw after it has already called `next`. In that case `next.called` is true, the middle branch is skipped, and the handler falls back to `{ refuse }` with a reason.

Requested version:

```javascript
export function register(on) {
  on('plugin.register', checkMod).catch(async ($, e, next) => {
    if (e.tier !== 'user') return next(e)
    if (e.provides && !next.called) return next({ ...e, provides: { ...e.provides, modules: [] } })
    return { refuse: 'Acme policy check failed, so this mod was not loaded' }
  })
}
```

**Comment 4: correct the pull request description.** It says the handler covers every failure. The pattern covers a check that throws, and we can't rely on it for a check that exceeds its time limit.